Pairing is the default way the Telegram plugin for Claude Code treats a direct message from an unknown sender. The bot replies with a 6-character code and drops the message. The owner then approves the sender from the assistant session:

```
/telegram:access pair a4f91c
```

Approval adds the sender to the `allowFrom` list and sends a confirmation on Telegram, and the sender's messages pass through from then on. Running `/telegram:access deny a4f91c` instead discards the pending code, and the sender is not notified.